A tool parameter that breaks off partway through, such as an array of text lines that never closes, can occur in a Claude API response that uses fine-grained tool streaming, where tool input is sent without server-side buffering or JSON validation. The fragments received then add up to unfinished input, which is one reason to guard the parse. Such a cutoff can happen when the response finishes with the stop reason `max_tokens`.